A Claude Code session that runs past 30 minutes counts as deep work, one lasting 5-30 minutes counts as feature development, and one that ends in under 5 minutes counts as a quick question or fix. Grouping sessions this way helps reveal how developers engage with the tool. The thresholds belong to the session duration analysis in Kashyap Coimbatore Murali's Claude Code ROI guide.